# Design Note: Keeping a Claude API Latency Experiment Out of Committed Code

**Context.** We are about to run a measured latency search on our Claude API workload: many changes weighed on our eval, within an approved budget. This note fixes where settings live at each stage.

**While searching.** Everything under test is set in the test runner or gated by a flag. The search switches settings often. Near the end it removes each kept change once from each result, caching among them, and returns any changed model, effort, thinking or fast mode setting to the value in the baseline, our current setup. A result can also be displaced at the last step. If it fails the quality bar in the final re-run, or exceeds the limit on the second wait (the other latency measure we constrain), the next tied or next eligible configuration is re-run in its place.

**After a result is chosen.** Its changes go in one at a time.

| Situation | Form of each change |
|---|---|
| Approver is present | An uncommitted edit |
| Approver is away | Its own patch file |

A commit happens only on the approver's word. The report and the timing code are offered for commit as well, and "don't commit" is one of the choices.

**After cutover.** The eval's numbers describe the eval's tasks, so one check remains. We open the production timing logs and read the wait at the percentile chosen for the search.